**Q: I always thought Claude's Microsoft 365 connector was strictly read-only. A colleague says it posted in Teams for her. Can it really do that, and could it mess with our team setup?**

The connector can do more than read once an organization enables write tools, the tools that let Claude take actions in Microsoft 365. With them enabled, the connector also exposes tools for sending and organizing email, managing drafts and calendar events, updating mailbox settings, creating and updating files in OneDrive and SharePoint, and sending Teams messages.

In Teams, the ability stops at messaging. Claude can send messages, but it can't change Teams settings, memberships, or permissions.